**Q: When would I use review-contract from Anthropic's legal plugin?**

Three situations are named in the description of the review-contract skill, which belongs to the Legal Productivity Plugin in the anthropics/knowledge-work-plugins repository. The first is reviewing a vendor or customer agreement. The second is when you need clause-by-clause analysis against standard positions, meaning your organization's preferred terms for each major clause type. The third is preparing a negotiation strategy with prioritized redlines (suggested contract edits, ranked by importance) and fallback positions. In each case the skill assists with the legal workflow but does not provide legal advice, and qualified legal professionals should review its analysis before anyone relies on it.